The `env` block of `~/.claude/settings.json` is where a third-party provider's environment variables go when you connect the Claude Code extension for VS Code to Amazon Bedrock, Google Cloud's Agent Platform, or Microsoft Foundry. Variables saved there reach both the extension and the Claude Code CLI. The variables come from your provider's setup guide, and `CLAUDE_CODE_USE_FOUNDRY` is one example.